**Q: For browser sign-in to Claude Desktop with Microsoft Foundry I registered a `localhost` redirect. It's the same thing as 127.0.0.1, so that should work, shouldn't it?**

Not for Entra ID, which matches the scheme, host and path of a redirect URI exactly and ignores only the port. The browser flow of Claude Desktop on 3P (third-party) with Microsoft Foundry, selected by setting `inferenceFoundryAuthFlow` to `browser`, needs the literal address `127.0.0.1`, not `localhost`.

On the Entra ID app registration, open **Authentication**, select **Add a platform → Mobile and desktop applications**, and add this redirect URI:

```
http://127.0.0.1/callback
```